Once a week, Aisha, an operations manager at a regional hospital supplier, skims vendor announcements and forwards only those that apply to her company's kind of account. One from Anthropic mentions files, skills and user management, and she needs to decide who should see it.

The label on the entry answers her. Anthropic's changelog lists the announcement "Files API, Skills API, and Enterprise user management are now out of beta" under two account types: Enterprise and API.

The content fits that labeling. The entry says all three are now stable APIs, that `/v1/files` and `/v1/skills` no longer need beta headers, and that the Admin API's group and custom role endpoints no longer need the `ce-user-management` header. Aisha forwards it to the colleague who administers the Enterprise account and to the developers who work with the API.